A comparison script for a hiking-trail description writer creates a fresh assistant configuration, then launches trial runs against it. Teammates sometimes revise that configuration minutes later, and the developer needs the trials to use exactly what the script defined. Agents in Claude Managed Agents are versioned, and passing only the ID string at session creation selects the latest version. Pinning uses the object form, with the `id` and `version` returned by `client.beta.agents.create()`. With `agent` holding that result, the TypeScript SDK call is:

```ts
const session = await client.beta.sessions.create({
  agent: { type: "agent", id: agent.id, version: agent.version },
  environment_id: environmentId,
  async_tools: { type: "enabled" },
  title: "Hello World Session",
});
```

`title` is an optional label for logs and dashboards. `async_tools` is optional and create-only. It lets the agent work while tool calls run and changes how the client answers calls.